Setup for the Claude Cookbook's "Session memory compaction" recipe (January 2026) begins by installing two Python packages, `anthropic` and `python-dotenv`, with pip's `-U` flag. The code then calls `load_dotenv()`, creates an Anthropic SDK client with no arguments and stores the model name `claude-sonnet-4-6` in a `MODEL` constant. Python 3.11 or higher and an Anthropic API key are required.

```bash
pip install -U anthropic python-dotenv
```

```python
import anthropic
from dotenv import load_dotenv

load_dotenv()
client = anthropic.Anthropic()
MODEL = "claude-sonnet-4-6"
```